"Where does this code execute?" is the primary question for classifying a function that Claude can call on Claude Platform. If the answer is the developer's own application, the function belongs to the client tools. If the answer is Anthropic's infrastructure, it belongs to the server tools. Who wrote the schema doesn't settle the category, since `bash` has an Anthropic-defined schema yet executes on the developer's side.